# Notion and the Shift from Finding Information to Doing the Work

Notion is a collaborative AI workspace in which teams and agents work together. Millions of people use it, from individuals to Fortune 100 companies. Anthropic's case study on Notion's use of Claude Managed Agents lists it as a large software company in North America and says Claude powers AI features across the product that help users write, search and automate data entry.

Simon Last, the Notion co-founder who leads its AI efforts, put the goal this way: "We want to automate busy work out of knowledge work and free up humans so they can do more high-value activities."

According to the case study, two challenges stood in the way. The first was findability. Notion users produce large amounts of knowledge in meeting notes, project docs, process guides and product specs. Before Claude, getting an answer meant searching pages manually or waiting for a colleague who knew where to look.

The second challenge appeared once AI agents could produce real work. Most agent interactions are one-to-one: a single person works with a single agent on a single machine. Nobody else can see what the agent produces, there are no approval workflows, and colleagues have no way to step in and iterate together.

Notion's answer to the second problem is agent orchestration built on Claude Managed Agents, Anthropic's suite of composable APIs for building and deploying cloud-hosted agents at scale. Teams delegate work, from coding to client deliverables, directly from their task boards. A team can kick off 30+ concurrent agent tasks from one board, and the results are routed to the right people for review.